So that its stable and beta surfaces can evolve independently, the Anthropic C# SDK keeps their public API types apart: there are no shared base types and no unified models. That separation doesn't require duplicated implementation. The CLAUDE.md contributor guide in anthropics/anthropic-sdk-csharp prefers moving common logic into an internal helper over keeping parallel stable and beta copies of it. Its example of this approach, used by the aggregators, is `StreamedToolInput`.